A student is building a lookup table that turns Claude's keyboard requests into real keystrokes. He is unsure which spellings to expect for things like the arrow keys or paging, and whether capital letters matter.

For the `key` action of the Claude Messages API's `computer` toolset, which presses a key or key combination, key names are case-insensitive. "Tab" and "tab" therefore name the same key. Common names are supported, including "Return", "Tab", "Escape", "Up", "Down", "Left", "Right", "Home", "End", "Page_Up", "Page_Down", "Delete" and "BackSpace".

Two spellings deserve attention. The paging keys contain an underscore, as in "Page_Up" and "Page_Down", while "BackSpace" is one word. The name goes in the `text` field of `ComputerKeyInput`:

```json
{ "text": "Page_Down" }
```

Since case is ignored, he can lowercase each name before looking it up in his table.